A client service associate works in spreadsheets and Word documents and asks why a finished review arrived only as markdown. The portfolio-rebalance-review skill in Anthropic's Claude for Financial Advisors plugin doesn't create other formats unless the advisor asks. At its close, Claude asks whether the advisor wants the draft plan exported to Excel and/or the rationale memo converted to Word/PDF. An analysis-only pass writes neither a plan nor a memo, so there the offer is the drift analysis converted to Word/PDF. Before generating an export, Claude is told to confirm what it should cover: this review only, or everything in the session. That scope question is asked once, and only where there is real ambiguity.